**No need to ask for references**

Priyanka runs the engineering side of a museum's visitor app. Out of habit, her code appends "Please cite your sources" to every visitor question before sending it to Claude along with matching exhibit articles.

That suffix can go. Her app sends each article to the Claude API as a `search_result` block, which carries a document's source, title and text, and citations are controlled by a field on that block. In Python the field is `"citations": {"enabled": True}`. Once it is set, Claude adds a citation on its own wherever its answer uses a search result, so "Which floor has the fossils?" can be sent without extra words.

The condition is that citations are enabled on every search result. Claude cites a result only if the setting is on, and a mix of enabled and non-enabled results returns an error.